**A cleanup job that sometimes succeeds and sometimes gets a 400**

A nightly job might archive or delete only `idle` sessions in Claude Managed Agents (beta) and still see mixed results, with some calls succeeding and others returning a 400 error. `idle` means that the agent is waiting for input, which doesn't prove that all work is done. One thing to check is an open workflow run, since both operations can go either way while one exists. To make the job reliable, have it ask the agent through a `user.message` to stop its runs, or let every run end, and act only when the session is `idle` afterward.